A logistics software vendor resells a dispatch assistant built on Claude to freight carriers, and one carrier has cancelled its contract. The vendor's engineer wants to know what winding down that account involves on Anthropic's side.

The vendor offers its carriers Enterprise Frontier Safeguards (EFS), and ending EFS for one customer involves these actions: moving the customer's traffic off EFS, removing the customer's eligibility mark, or deleting the customer's user profile.

Two of them leave a visible trace. Once the mark is removed, `programs.efs` on the user profile reads `null`, which is expected. If a status change webhook event names a deleted profile, retrieving that profile returns a 404 error.

Moving traffic is also the response when `programs.efs.status` is `rejected`, since Anthropic can then refuse the customer's requests in a workspace with EFS on. A customer on zero data retention (ZDR) instead of EFS follows the rules for stopping ZDR.